Inside a knitting-pattern design chat lives a function called after every turn that slices the oldest messages off the list. Its author added it out of worry that old turns would pile up even with automatic summarizing switched on.

With threshold compaction (beta, Claude Messages API, header `compact-2026-01-12`), that function is unnecessary. When input tokens reach the threshold, the response includes a `compaction` block, which holds a summary of the conversation. The client appends each response whole, including any such block. On the following request the API automatically drops every content block that comes before the `compaction` block and continues from the summary. In Python, the client's whole job is one line:

```python
messages.append({"role": "assistant", "content": response.content})
```

Appending `response.content` in full is what keeps the block in the history.